`client.organization.rate_limits` is the Python SDK accessor for the organization-level endpoints of the Rate Limits API, part of the Claude Admin API. Its workspace counterpart in Python is `client.organization.workspaces.rate_limits`. The other SDKs name the organization-level accessor as follows:

| SDK | Organization-level accessor |
|---|---|
| TypeScript | `client.organization.rateLimits` |
| C#, Go | `client.Organization.RateLimits` |
| Java | `client.organization().rateLimits()` |
| PHP | `$client->organization->rateLimits` |
| Rust | `client.organization().rate_limits()` |